**`project_file` attachments in the Claude Compliance API**

`project_file` is the attachment `type` that the Compliance API (for Claude Enterprise organizations) gives to a file uploaded to a claude.ai project, such as a PDF, an image, or a spreadsheet. Its content comes from the Download file content endpoint. The ID prefix is `claude_file_`, as in `claude_file_01UaT9wBcDfGhJkLmNpQrSv7`. In the new projects experience, where a project is one ongoing conversation that Claude coordinates, the prefix is `claude_proj_file_`.